An inside sales coordinator receives two inquiries without drawings. One customer described the part in an email, and the other attached only a 3D file. She asks the estimator how the features from each get labeled.

The geometry estimate contract in the claude-for-manufacturing plugin (anthropics/claude-plugins-official) treats them as separate paths. Path A means text specifications with no drawing. Every feature row on it has `reading_basis`, the field recording how a value was read, set to `from_text`, and the estimate supports a ROM only, never a firm quote.

Path C1 means a STEP or other 3D file with no drawing. A C1 row read from a STEP file has no tolerance to read, so its `tolerance` is null, its basis is `unreadable_flagged`, and it appears on the `unreadables` list. The contract also marks STEP import through the connector as unverified.